To influence how deeply Claude Sonnet 5 thinks, a developer adjusts `effort`. The model then chooses how much thinking to do, guided by that setting. This behavior is called adaptive thinking, and a request does not need to turn it on, since Claude Sonnet 5 enables it by default. Earlier Claude models offer a manual approach using `budget_tokens`, which goes by the name extended thinking.